**Q: Need a web chat front end on top of the Agent SDK, with replies that stream in. Any sample?**

The Simple Chat App demo fits. It's part of Anthropic's `anthropics/claude-agent-sdk-demos` repository and is a chat UI built with React and Express, backed by the Claude Agent SDK. It shows a full conversation loop over WebSocket with streaming responses.

To try it, clone the repository, change into the Simple Chat App's own directory, and follow the README there. The prerequisites are Bun (or Node.js 18+) and an Anthropic API key. Since the repository's demos are for local development only, don't deploy this one to production or use it at scale.